**Alerts and small overruns when a user runs out of tokens**

Usage slightly above a user's token limit is expected in a third-party (3P) deployment of Claude Desktop, because Claude completes the current message and its steps before halting. An immediate halt remains in four cases: sessions over SSH, sessions in WSL, a waiting message, and background work. An organization that wants an alert can have its system watch the OpenTelemetry collector for the moment a user hits `inferenceMaxTokensPerWindow`. Both changes date from v20.12914.0 on 2026-12-31, and the record to watch for is `custom3p_token_limit_reached`.